Tomasz keeps seeing the letters "MCP" in his team's design discussions and has been nodding along. Before next month's planning meeting, he wants a proper introduction and then something deeper.

MCP stands for Model Context Protocol, and Claude Academy covers it with two courses in the "Learn the products" group. "Introduction to Model Context Protocol" has 10 lessons and takes 1 hr. "Model Context Protocol: Advanced topics" has 11 lessons and takes 1.5 hr. Each of the two comes with 1 quiz and a completion badge. Tomasz can open academy.claude.com/courses, go to "Learn the products", take the introductory course one evening and the advanced one on another, for a total of 2.5 hours.